Dana leads a small data team and has been writing her own spot-check questions to see whether new hires absorbed their Claude training. She also wants a clear finish line for them.

The Claude Academy course "Claude on Google Cloud", which teaches Claude on Google Cloud's Vertex AI using Claude Haiku 4.5, already has those checkpoints. It contains nine quizzes. Eight of them close the eight topic modules, one quiz each, running from "Quiz on accessing Claude with the API" to "Quiz on agents and workflows". The ninth is the "Final assessment quiz", which comes after all the modules. The course also has a completion badge. Dana can ask each hire to take the quiz at the end of every module and then finish with the final assessment.